Audit logging gets turned on as a side effect of one action in Claude Console: an admin enabling the Compliance API. Anthropic says the change is immediate, with the API active as soon as it is switched on. This applies to admins of eligible standalone Claude API or Claude Platform on AWS organizations, who can perform the step themselves since the Compliance API became self-serve.